"Before agentic investigations, we had to choose between depth and speed," one security executive said in a Claude customer case study. In his view a benchmark only shows that a model can handle a known problem under controlled conditions, while his company needed unknown problems solved in live customer environments thousands of times daily, each with expert-level depth. He called this "a fundamentally different challenge" and said Claude Opus 4.6 is meeting it. The speaker was Dustin Hillard, CPTO of eSentire.